**How much of Twilio's API does the Claude plugin search?**

According to its listing on the Claude marketplace, the Twilio plugin works across 1,800+ Twilio endpoints. When you ask how to do something with Twilio, the listing says Claude finds three things for you within that range: the right API, its parameters and code samples. A question about sending a WhatsApp message or verifying a user with a one-time password (OTP) is the kind of request it describes. The material comes from Twilio's docs and API specs, and the plugin is used inside Claude and Claude Code.